**Q: I've got a model in my settings file, another in an environment variable, and I sometimes pass a flag. Which one does Claude Code use?**

Claude Code has five ways to set the model, from highest priority to lowest:

1. `/model <alias|name>` during a session, or `/model` alone to open the picker
2. `claude --model <alias|name>` at startup
3. the `ANTHROPIC_MODEL` environment variable
4. the `model` field in a settings file
5. `ANTHROPIC_DEFAULT_MODEL`, the default for new sessions

In your setup, the `--model` flag wins when you pass it. Without the flag, `ANTHROPIC_MODEL` outranks your settings file, while `ANTHROPIC_DEFAULT_MODEL` ranks below it, so check which of the two variables you set.